**`nextPollMs` is a recommendation (MCP Events)**

`nextPollMs`, the delay that a server returns from `events/poll`, does not bind the client. Under the MCP Events extension as accepted in SEP-3415 (Final, created 2026-10-05), a client MAY poll less often, for example because of its own scheduling limits. Polls carry no server state, so slow polling has a single risk: the cursor (the client's saved position) can fall outside the upstream system's retention window. The server reports that with `truncated: true`.